**Finding the project and issue behind a Sentry event ID**

Sometimes a bare event ID, a 32-hex-character string, is all that is known, while Sentry's single-event path also needs a project slug. An organization-level lookup fills that gap by mapping the ID to its project and issue. According to the sentry-api skill in Anthropic's claude-tag-plugins repository, that lookup is the `eventids` endpoint, here for an organization with the slug `acme`:

```
GET /api/0/organizations/acme/eventids/{event_id}/
```